Incident notes at a ski-resort staffing service are supposed to say where a stalled scheduling agent lives. The developer keeps a side table, filled in whenever a run starts, that maps each session to its organization and workspace, and the table has gaps for runs that teammates started.

Claude Managed Agents already puts that information in the session webhook, the signed POST that Anthropic sends when a session changes state. Its `data` object looks like this, leaving out the deprecated `id` field:

```json
"data": {
  "type": "session.status_idled",
  "session_id": "session_01XYZ...",
  "organization_id": "8a3d2f1e-...",
  "workspace_id": "c7b0e4d9-..."
}
```

`organization_id` and `workspace_id` say where the session belongs, `session_id` says which session it is, and `type` says what happened. The incident note can copy all four once the Python SDK's `client.beta.webhooks.unwrap()` has verified the signature. For the session's current state, the handler fetches it by `session_id`.